# Decision guide: threshold or background compaction on the Claude API

Compaction condenses the earlier turns of a conversation into a summary so that the conversation can continue within the context window. The Claude API offers two triggers, each behind its own beta.

| | At a token threshold | On demand |
|---|---|---|
| Beta | `compact-2026-01-12` | `compact-2026-09-04` |
| Who writes the summary | The request that crosses the threshold, before it answers | A separate request |
| Does a turn wait? | Yes, the turn that crosses | No, if the request is sent in the background |

Threshold compaction is configured with these request fields, shown in Python. The API accepts no threshold below 50,000 tokens.

```python
extra = {
    "betas": ["compact-2026-01-12"],
    "context_management": {"edits": [{
        "type": "compact_20260112",
        "trigger": {"type": "input_tokens", "value": 50000},
    }]},
}
```

**Wait time.** A Claude Cookbook latency demo published November 2, 2026 ran ten insurance claims in one conversation. The longest wait was 21.4 seconds with a 50K threshold, 4.9 seconds in the background, and 5.4 seconds with no compaction.

**Prompt size.** Background compaction lets the prompt grow larger, because turns sent while the summary is in progress include the whole history. In the same demo the prompt peaked near 70,000 tokens in the background, near 56,000 at a threshold, and near 96,000 uncompacted.

**Which to choose.** If conversations run long enough to compact and a person waits on every turn, compact in the background. The condition is that the summary must be requested early enough for the in-between turns to fit in the context window. Latency changes with service conditions, so your timings may differ from the demo's.